An operations manager at a logistics firm in Japan is reading through a conference program. Her executives are pushing AI from above while her staff experiment on their own. She wants a talk that addresses both, speaks to her country, and points her toward local peers.

Jun Tsuji's session on the democratization of software development matches that list. It was billed as the close of Day 1 of a Code with Claude event. Its stated topics were what the lowered barrier to building software means for Japan and how to get more involved in the Japanese Claude Community.

The description named two things the session would draw on. One was the global Built with Opus hackathon. The other was how companies are adopting AI both top-down and bottom-up, the two directions she sees at her own firm.